A used-car dealership platform is assigning settings to three jobs: small helper agents that tidy listing titles, an agent that schedules test drives, and an agent that tackles a difficult pricing-engine bug. The developer needs a first guess at how hard Claude should work on each.

Claude Platform's effort parameter has a general guide for this:

- `low` suits simpler tasks that need the best speed and lowest cost, such as subagents. That fits the title helpers.
- `medium` suits agentic tasks balancing speed, cost and performance, like the scheduler.
- `high` suits complex reasoning, difficult coding problems and agentic tasks, like the bug hunt.

One rule overrides the guide: where a model's own recommended effort levels differ, follow those. Claude Opus 5.6, for instance, is recommended to start at an explicit `medium` before other levels are tested.